A freelance developer has been asked to scope an agent for a client's error-tracking workflow. Before estimating the work, he wants to know which complete example applications Anthropic has already published on its hosted agent runtime.

Full apps built on Claude Managed Agents are in the `managed-agents` directory of the GitHub repository anthropics/claude-quickstarts. They include:

- the Slack and Linear bots,
- the Sentry triage agent,
- the road trip planner,
- the MCP server,
- the self-hosted sandbox variants.

The Sentry triage agent is the one closest to his task. These apps are not in the `managed_agents` directory of anthropics/claude-cookbooks, which holds notebooks and now points to claude-quickstarts for them. He can browse the apps at https://github.com/anthropics/claude-quickstarts/tree/main/managed-agents.